Students in a language school's small-group rooms sometimes get stuck and need the teacher. Mei, who maintains the school's Windows app, wants to know where her code learns that a group has asked for assistance, and where it learns how the request turned out.

The Zoom Video SDK for Windows handles this with two callbacks on `IZoomVideoSDKDelegate`, the interface that delivers SDK events. Subsession is the SDK's word for a breakout room. `onSubSessionUserHelpRequest` is called when a help request is received from a subsession and supplies an `ISubSessionUserHelpRequestHandler*`. `onSubSessionUserHelpRequestResult` is called with the help request result, given as a `ZoomVideoSDKUserHelpRequestResult` value.

```cpp
void onSubSessionUserHelpRequest(ISubSessionUserHelpRequestHandler* pHandler) override {
    // Called when receiving help request from subsession
}

void onSubSessionUserHelpRequestResult(ZoomVideoSDKUserHelpRequestResult eResult) override {
    // Called with help request result
}
```

The request and its outcome arrive separately, so Mei alerts the teacher in the first method and shows the result in the second.